**The `block` parameter of Deny Connector Request**

`block` is an optional boolean body parameter of the Claude API's Deny Connector Request endpoint, `POST /v1/organizations/connector_requests/{directory_connector_id}/deny`. Its default is `false`. Set to `true`, it makes the call do a second thing besides denying the members who are waiting on the directory connector: it sets a Connector Request Block, which stops members from asking for that connector. The endpoint is part of the beta Connectors API (header `anthropic-beta: ce-connectors-2026-09-16`), open to Claude Enterprise organizations only, excluding Claude Platform (Claude Console) organizations and organizations with HIPAA readiness enabled.